Hoping to return to a finished report, the developer of a sheet-music annotation tool starts `/claude-api cost-optimize` and leaves for lunch. Questions are waiting on his return: what outcome check can he provide, and does he approve a run that will spend API money?

The pause is intended. Unlike the `prompt-audit` subcommand, which audits prompts, skills and tool descriptions, the Claude API cost-optimization workflow is interactive by design and is not expected to complete the audit in one shot. It works through two situations with the developer rather than assuming: when context for a cost lever is missing, and when a step would spend real money. A paid baseline run is an example, since its expected cost is stated and approved first. If he declines, the workflow continues with a baseline labeled as an estimate.